**I edited a few lines in my teacher plan and moved things around on a worksheet. If I ask Claude for a revision, my edits should survive, right?**

Yes, according to the revision rules in the `k12-lesson-differentiation` skill (anthropics/k12-teacher-skills). Claude changes `differentiation.json`, the lesson's content file, first. In a Claude Doc it edits only the affected part. If some text reads differently from what Claude wrote, Claude assumes a person changed it and leaves it alone unless that is the part you asked it to change. On the Design canvas, Claude reads each affected artboard, keeps your edits, changes only what was requested and rewrites just that artboard. It never recreates the canvas.